**Our chat UI renders every `text` block in the response. That captures everything Claude says while async tools run, correct?**

Not on every model. With the Claude API, what Claude writes doesn't always arrive as a `text` block. On some models, text written before a tool call can come back as a `thinking` block instead. That includes text ahead of a call to `wait`, the tool Claude uses to wait for async results. At the default `thinking.display` setting on those models, the block is empty.

A UI that shows only `text` blocks can therefore miss a remark that Claude made just before a tool call. If users have to see such remarks, give Claude a tool that sends the user a message; that makes delivery more likely, though not certain.